Reviewing a student's first Claude Code plugin, a bootcamp instructor named Ilse finds scripts located in three different ways. One path starts from the student's user folder, one starts with a dot, and one starts with a tilde. She wants to know which of them to accept.

None of them passes. The plugin-structure skill in Anthropic's plugin-dev plugin says never to use these forms:

- Hardcoded absolute paths, such as `/Users/name/plugins/...`
- Relative paths from the working directory, such as `./scripts/...` in commands
- Home directory shortcuts, such as `~/plugins/...`

Plugins install in different locations depending on installation method, operating system conventions and user preferences. The skill's replacement is `${CLAUDE_PLUGIN_ROOT}`, the environment variable for paths inside a plugin. Ilse asks the student to rewrite all three on this pattern:

```json
"command": "${CLAUDE_PLUGIN_ROOT}/scripts/tool.sh"
```